Every night a Rust job asks Claude for a long inventory report for a chain of garden centers. Nobody watches it run. The request is streamed, and the developer wrote a loop that reads each event and throws it away, just to reach the end. That loop is unnecessary in the Claude API Rust SDK. When a program needs only the complete message from a stream, it can skip the event loop and call `final_message()` directly:

```rust
let mut stream = client.messages().create_stream(params).accumulate().await?;
let message = stream.final_message().await?;
println!("{} output tokens", message.usage.output_tokens);
```

The `accumulate()` call, placed before `.await`, tells the stream to build the final message, and `final_message()` returns it. The nightly job keeps a streaming request while its code handles one finished message, with no `try_next()` calls at all.